One long Bash script handles all Claude administration at a solar-panel monitoring firm: it creates workspaces, adds members, invites new hires and downloads usage reports. The firm wants to retire as much of it as possible in favor of Terraform.

The Anthropic Terraform provider's organization resources call the Admin API and cover part of that list. They manage workspaces and their members, service accounts, federation rules, encryption keys, and OpenTelemetry destinations. Workspace creation moves to `anthropic_workspace`, membership to `anthropic_workspace_member`, and service accounts to `anthropic_service_account`.

The rest of the Admin API has to be called directly, including Developer API keys, invites, and usage reports. The firm ends up splitting the script: Terraform takes over workspaces and membership, while a shorter script keeps sending invites and fetching usage reports through direct Admin API calls.